**A lookup table that guesses how hard each alert is**

For years an intrusion alert triage service has scored incoming alerts with its own rules, then assigned each a fixed number of tokens for reasoning. The verified team behind it is now adopting Claude Mythos 5 and wonders how to carry the table over.

Those fixed amounts come from extended thinking, the manual `budget_tokens` mode found on earlier Claude models. Claude Mythos 5 uses adaptive thinking, which is always on: the model itself decides how much to think about each request.

The developer's lever is the effort parameter, which steers that decision. On the Claude API it defaults to `high` for Claude Mythos 5, so a request that sets nothing gets `high`. The table of token amounts can go, with effort taking over as the control.